**My tool crashed. Do I skip sending a result to Claude?**

*When my Python function throws during Claude API tool use, there's no output, so I've been leaving that result out.*

Claude still needs a tool result block for that request, even after a failure. Wrap the call in `try`/`except` and report the exception in the result. In this code, `tool_request` is Claude's tool use block and `run_tool` is your own function that runs the named tool:

```python
try:
    tool_output = run_tool(tool_request.name, tool_request.input)
    tool_result_block = {
        "type": "tool_result",
        "tool_use_id": tool_request.id,
        "content": json.dumps(tool_output),
        "is_error": False
    }
except Exception as e:
    tool_result_block = {
        "type": "tool_result",
        "tool_use_id": tool_request.id,
        "content": f"Error: {e}",
        "is_error": True
    }
```

The failure branch keeps the same `tool_use_id`, puts the error text in `content` and sets `is_error` to `True`.